The incident plan for a spreadsheet-formula assistant has one trigger for encryption-key trouble: an email from Anthropic arriving in a shared inbox. A new developer asks whether that covers every case.

It covers one cause, and only usually. The assistant's Claude Platform workspace uses a customer-managed key (CMEK), kept in the team's own key management service and available through Enterprise Frontier Safeguards (beta) or Enterprise Data Controls.

When the key is revoked or disabled, Anthropic usually emails the organization's members who can manage encryption keys. On Claude Platform on AWS and Claude Models on Google Cloud (Anthropic managed), the usual recipient is instead the person who completed the organization's setup.

When the key management service can't be reached, no one is told. The plan needs a second trigger, such as watching Messages API responses for a 503 error with the code `cmek_key_unreachable`.